**Keeping branch history and limiting pushes**

Blocking force pushes in GitHub is the step to take for a branch whose history needs to be kept. Likewise, a branch other than the default one needs rules of its own if Claude's commits should not be pushed to it freely. Both measures are part of preparing a repository for PR Steward, the Claude feature that commits fixes to pull requests, and they come in addition to the approval rule on the default branch.